Putting the participants control header ahead of the audio header breaks a Zoom Windows SDK build, because the participants header uses the `AudioType` enum without including its definition. The Zoom plugin for Claude marks this order as one that causes errors in its guide "Common Build Errors and Solutions":

```cpp
#include <meeting_service_components/meeting_participants_ctrl_interface.h>
#include <meeting_service_components/meeting_audio_interface.h>
```

The repair is to reverse those two lines, so the header included first is `<meeting_service_components/meeting_audio_interface.h>`.